**Halfway through a long job, our agent turned out to need one more MCP server. Back in early May 2026 I couldn't find a way to adjust that on the fly. Did Claude Managed Agents add one?**

It did. On May 19, 2026, Claude Managed Agents added the ability to update the agent's configurations associated with an active session, meaning a session still in progress. Two kinds of configuration were covered: the MCP server configuration and the tool configuration. In your situation, the MCP server configuration is the one to update, and the change is made against the session that is already running.